Around 75% less, on average, is the reduction in running cost that Anthropic claims for its new small model when measured against Claude Haiku 4.5. Put another way, Anthropic says the average cost of running it is roughly a quarter of what Claude Haiku 4.5 costs. The model behind that approximate figure is Claude Haiku 5.5, with the API model ID `claude-haiku-5-5`.